Summaries from a translation-tool company's news bot land in a chat thread, scroll away within a day, and are padded with leaderboard updates that nobody acts on. The developer who maintains the bot wants a lasting archive and a tougher filter.

The Field monitor quickstart for Claude Managed Agents specifies both. Its final step writes a dated digest page to Notion, under the team's field-watch database, so each week's brief sits beside earlier ones. The prompt then closes with its filter:

```text
Be ruthless about signal. A paper that restates a known result with a new benchmark is noise. A blog post that says "we shipped this in prod and here's what broke" is signal.
```

By that rule, a production report of what failed earns a place in the digest, and a familiar result rerun on another benchmark does not.